Midway through co-writing a novel, an author tells the writing app to switch from American to British spelling. The app rewrites its top-level system prompt, and the chapters already in the conversation are reprocessed. On the Claude API, editing system prompt content invalidates both the system cache and the messages cache.

A mid-conversation system message avoids that. The app leaves the original prompt alone and appends the new instruction inside `messages`, behind the cached prefix:

```json
{"role": "system", "content": "Use British spelling from here on."}
```

Nothing before that point changes, so the prefix still matches. No beta header is required. The form is available on Claude Opus 4.8, Opus 5, Opus 5.5, Opus 5.6, Fable 5, Fable 5.1, Fable 5.2, Mythos 5, Mythos 5.1, Mythos 5.2, Sonnet 5.5, Sonnet 5.6 and Haiku 5.5.